**The arithmetic for a summarization budget**

*Never priced an API project before. Walk me through estimating a Claude summarization job?*

There are three steps. First, summarize a few of your own documents with the model you plan to use. Second, multiply each response's input and output token counts by that model's rates on Anthropic's Pricing page. Third, average those costs and scale the average to your full document count.

Anthropic's estimate for Claude Opus 5.5 shows the math. An agreement of 108,000 input tokens at $4.00 USD per million costs $0.432, and 6,200 output tokens at $20.00 USD per million cost $0.124. That is $0.556 per agreement, or $556.00 USD for 1,000. Sample more than one document, because output length varies by document and from run to run.